**`renames` in a Claude Code `marketplace.json`**

`renames` is an optional top-level object in `marketplace.json`, the file that defines a Claude Code plugin marketplace. Each key is a former plugin `name`. The value is either the plugin's current name or `null`, which marks a plugin that the maintainer removed. In the fragment below, `old-linter` is now called `linter`, and `legacy-deploy` has been removed.

```json
"renames": {
  "old-linter": "linter",
  "legacy-deploy": null
}
```